**Q: Does `claude-mythos-preview` take a response schema, or do I have to be on a numbered release?**

`claude-mythos-preview` is supported. Structured outputs, which make Claude's response follow a JSON schema that you send with the request, work on that model and on three numbered Mythos models: `claude-mythos-5-2`, `claude-mythos-5-1`, and `claude-mythos-5`. The Fable family has matching coverage with `claude-fable-5-2`, `claude-fable-5-1`, and `claude-fable-5`. That makes four Mythos IDs and three Fable IDs. The feature's own status on the Claude API is stable. With the Anthropic Python SDK, put the ID you want in the `model` argument of `client.messages.parse` and a Pydantic `BaseModel` class in `output_format`.